Hundreds of papers is the scale of literature that Anthropic cites when describing help for university researchers. Working through a body of literature that large is one of three research tasks the company names on its higher education page; the other two are interpreting a dataset and refining a methodology section. Anthropic says Claude can do each of them.